A client facing a debt collection suit may need an answer to collection complaint, a motion to vacate default, a debt validation letter or an FDCPA demand letter, and these four form the consumer group of templates. A family matter draws on another four: financial affidavit, motion to modify, custody declaration and protective order petition. A certificate of service, notice of appearance and motion template serve general litigation. These groupings belong to the common template set of the draft skill in the legal-clinic plugin of Anthropic's claude-for-legal repository.